`kubernetes/server/chart`, when upgraded to turn on the egress gateway (the `cma-egress` proxy) for self-hosted Claude Managed Agents, also adds a network policy over the servers' pods. That policy closes 9464, the metrics port, and admits every source on 8400, the API's port. Kubernetes network policies add up, so one admitting policy is enough to let a connection through. A limit of your own on port 8400 therefore stops working unless `cma-server-values.yaml` contains this setting:

```yaml
egressGateway:
  ownAPIPortPolicy: true
```